An operations engineer, Idris, runs the Claude Code self-hosted runner and has alerts that search its logs for certain phrases. Before upgrading, he checks whether anything will break.

Claude Code 2.1.352 made two breaking changes to the self-hosted runner. The first is log text: `may be severed` and `NOT reaching the child` are gone. Idris should update his alerts to look for `WARNING` lines containing `NOT delivered` or `never acked`.

The second concerns `EnterWorktree`. With workspace trust, it now refuses a submodule, or a repository that the session didn't start with. There are two ways around this: use `cd`, or add the directory in the wrapper:

```
--add-dir <path>
```

Idris needs to handle both before upgrading, since his old alert phrases no longer appear in the logs.